**Q: `gcloud` and `az` can't find credentials in Claude Code's Bash sandbox. I was going to allow writes to `~/.config/gcloud` and `~/.azure`. Good plan?**

Don't do that. If those folders are writable, a sandboxed command could leave code there that `gcloud` or `az` later runs outside the sandbox.

The sandbox hides these tools' saved credentials by default, and the fix is to run the specific commands you need unsandboxed. Add them to `sandbox.excludedCommands`, for example:

```json
["gcloud projects list", "az account show"]
```

Excluded commands run with your full access to files and hosts, so list the individual commands you actually use and keep any patterns narrow.